An in-house lawyer reviewing a draft brief wants to see which statements have been confirmed and which are still guesses. The brief-section-drafter skill, part of the litigation-legal plugin in Anthropic's claude-for-legal repository, tells Claude to flag unconfirmed material with three inline markers and to use them liberally:

- `[VERIFY: specific factual assertion]` marks anything not confirmed against the record.
- `[UNCERTAIN: specific legal proposition]` marks anything not confirmed against current authority.
- `[CITE NEEDED: specific cite — fact/rule believed but cite not yet pinned]` marks a point believed true that still lacks its citation.

The markers make the verification step explicit. The lawyer can tell from each label whether to open the record, check the law, or find a citation. Under the skill, a draft with unresolved markers is not final, so she clears each one before treating the text as finished.